**Code review: reading the confirmation from Delete Session Resource**

A Python cleanup script calls the Claude API's beta endpoint `DELETE /v1/sessions/{session_id}/resources/{resource_id}` to delete a resource from a Managed Agents session. It parses the JSON reply into a dictionary named `body` and logs the outcome. The submitted version was:

```python
def log_deletion(body: dict) -> None:
    if body["type"] == "deleted":
        print("removed", body["id"])
```

The reviewer compared it with a sample 200 response:

```json
{
  "id": "sesrsc_011CZkZBJq5dWxk9fVLNcPht",
  "session_resource_id": "sesrsc_011CZkZBJq5dWxk9fVLNcPht",
  "type": "session_resource_deleted"
}
```

**Comment 1: the type check never matches.** The reply is a `BetaManagedAgentsDeleteSessionResource` object, the confirmation of a deletion, made up of `type`, `session_resource_id` and `id`. Its `type` has only one possible value, `"session_resource_deleted"`, so a comparison with `"deleted"` is always false and nothing gets logged.

**Comment 2: `id` is deprecated.** Reading `id` returns the right value, since `id` and `session_resource_id` are always identical, as the matching `sesrsc_` strings in the sample show. The field to use is `session_resource_id`, a string that holds the deleted session resource's ID. Switching fields does not change the script's output.

The revised function:

```python
def log_deletion(body: dict) -> None:
    if body["type"] == "session_resource_deleted":
        print("removed", body["session_resource_id"])
```